How many helpers can grade at once? The author of a science-fair judging tool has 60 project write-ups and wants one AI helper for each, all inside a single session.

Claude Managed Agents (beta) gives each agent its own session thread and allows a session at most 25 child threads at a time, a child being any thread other than the primary one. Finishing does not free a place: an idle thread counts until it is archived. After 25 write-ups are graded, the tool has to archive the idle threads to make room. In Python:

```python
archived = client.beta.sessions.threads.archive(thread.id, session_id=session.id)
```

Archiving succeeds only on an `idle` thread. Three kinds of thread stay outside the count of 25: the primary thread, advisor consultation threads, and the threads of a workflow run.